**Four contrasts in the email-sequence skill**

Several instructions in the `email-sequence` skill, which ships in the Marketing plugin of Anthropic's knowledge-work-plugins repository, come in pairs that are easy to confuse.

| Topic | One side | Other side |
|---|---|---|
| Brand voice | Configured in local settings: applied automatically, and the user is informed | Not configured: the user is asked for guidelines |
| Opening text | Subject line: under 50 characters where possible | Preview text: 40-90 characters |
| Call to action (CTA) | Primary: one in each email | Secondary: only if appropriate for the sequence stage |
| Example branches | Opened email 2, no click: send email 2b | Clicked in email 1: skip to email 3 |

On voice, the skill also sets a fallback. When nothing is configured and the user has no guidelines to offer, Claude is instructed to write in a clear, conversational professional tone.

Subject lines and preview text do different jobs. Each email gets 2-3 subject line options that vary among curiosity, benefit-driven, urgency, personalization and question-based approaches, along with a note on mobile preview behavior. Preview text must not repeat the subject line; it complements it with context or intrigue intended to increase the chance of an open.

The primary CTA is written out as button text plus a destination, and both example branches depend on whether a CTA was clicked. Branching conditions are alternate paths based on engagement. In the first example, email 2b is a softer re-ask sent in place of email 3. In the second, a recipient who has already clicked bypasses email 2.